An exporter's senior accountant reaches quarter end with euro invoices outstanding, derivatives whose value has shifted and no tax expense on the books yet. The last three of eight period-end adjustments in the financial-statements skill, from Anthropic's knowledge-work-plugins finance plugin, match those open items. FX revaluation revalues foreign-currency-denominated monetary assets and liabilities at period-end rates, so he restates the euro receivables using the rate at the close of the quarter. The tax provision records income tax expense in both forms, current and deferred. Fair value adjustments mark to market investments, derivatives and other fair-value items, which takes care of the derivative positions. He prepares all three entries and passes the statements to a qualified financial professional, the review that the skill calls for before use in reporting or filings.